Customers of Claude Platform on AWS who want Anthropic Human Review off have exactly one route, and the same holds for customers of Claude Models on Google Cloud (Anthropic managed). Anthropic Human Review is the process in which approved Anthropic reviewers examine what automated safety monitoring has found. No other method disables it on either platform: the workspace has to use Enterprise Frontier Safeguards (EFS), where that review is always off.